**Before I write any integration code, can I just have a conversation with Claude to get a feel for it?**

*I'm the kind of person who likes to kick the tires, and setting up an SDK seems like a lot for a first impression.*

Yes. Go to claude.ai (https://claude.ai), which is Anthropic's destination for chatting with Claude.

Once you shift from conversation to development, the developer resources are elsewhere. The Claude Console at https://platform.claude.com/ is for crafting and testing prompts in your browser, and the Quickstart at platform.claude.com/docs/en/get-started shows how to make a first API call in minutes.